Will the monthly ad budget be overspent? Where should budget be added or moved, and which channel is worth it? Questions like these have a dedicated skill in PaidSync, a Claude marketplace plugin for a user's own ad accounts. The same skill takes questions about pacing, whether to scale, a promo budget, or a spend cap or alert. Its name is `budget-pacing`.